An architecture firm's lead agent reviews building plans with help from two specialists the team tuned by hand, one for measurements and one for materials. The firm wants only those two used, never a helper that the lead invents on the spot.

On the Claude Managed Agents (beta) `multiagent_20261001` type, self-defined helpers are inline agents, enabled by default. Two settings look alike and do different things. Disabling `subagents.inline_agents` stops self-defined agents and keeps the roster, the list holding the two specialists:

```json
"inline_agents": {"type": "disabled"}
```

Sending `subagents: {"type": "disabled"}` goes further and turns the roster off too, which would remove both specialists from use.

There is a second place to check. When dynamic workflows are on, the firm must also disable `inline_agents` under `workflows` and list its two specialists in `workflows.predefined_agents`.